**`AnthropicServiceException` (Java) and `AnthropicApiException` (C#)**

`AnthropicServiceException` is the base class caught last in a Claude API Java error chain, following `NotFoundException` (404) and `RateLimitException` (429). `AnthropicApiException` fills that final position in the C# SDK, after `AnthropicNotFoundException` and `AnthropicRateLimitException`. The Java version, with classes from `com.anthropic.errors`, looks like this:

```java
try {
    // Claude API call
} catch (NotFoundException e) {
    // 404
} catch (RateLimitException e) {
    // 429
} catch (AnthropicServiceException e) {
    // other API errors
}
```